**Q: How do I run my plugin's Node script from a Claude Code slash command?**

Use the bash-execution syntax, which is an exclamation mark followed by a shell command in backticks. The command-development skill in the plugin-dev plugin (anthropics/claude-plugins-official) gives this pattern for running plugin-provided Node.js scripts:

```markdown
!`node ${CLAUDE_PLUGIN_ROOT}/scripts/script-name.js $1`
```

`${CLAUDE_PLUGIN_ROOT}` is the environment variable for the plugin's root, and it keeps the path portable. `$1` is the first positional argument given to the command. The skill's example command `commands/analyze.md` applies the pattern with a script named `quality-check.js`, and its frontmatter declares `allowed-tools: Bash(node:*), Read`.